**Q: Can the primary Claude model run fast while its server-side fallback runs standard? Which value wins if they disagree?**

A: The entry wins. With server-side fallback, where the Claude API passes a refused request to another model, a `speed` on a fallback entry overrides the speed that the attempt would otherwise take from the request. Leave `speed: "fast"` on the request and give the entry a standard speed, shown here in Python with `model` holding your fallback's ID:

```python
{"model": model, "speed": "standard"}
```

One setup blocks this. Under `fallbacks: "default"`, no entry can carry `speed`, so you have no per-attempt control. Replace `"default"` with a list that names your fallback models, and you can then choose a speed for each one.